Ingrid works in internal audit at a furniture retailer. She once found an estimated cost that was never backed out the next month, and another entry far larger than usual that nobody had questioned. An entry that balances does not satisfy her; she wants to know whether the team's AI tool looks for problems like these.

The review checklist in the journal-entry skill of Anthropic's finance plugin goes beyond arithmetic. Before an entry is finalized, it verifies that the entry is consistent with prior period treatment and that the reversal flag is set appropriately, noting that "accruals should auto-reverse." It checks that supporting documentation is referenced or attached and that the entry is within the user's approval authority. It also checks that there are no unusual or out-of-pattern amounts that need investigation. Ingrid's two cases fall under the reversal item and the unusual-amount item. Qualified financial professionals should review entries before posting.